A manual request is how you start Claude Code's PR Steward on a GitHub pull request opened by `github-actions[bot]`, since automatic starts don't happen for that author. The request is a `@claude steward` comment on the pull request in question. You're in this case when you see `PR Steward didn't start: it doesn't start by itself on a pull request from github-actions[bot]`.